`schema_compilation_rate_limit_exceeded` is an error code on a 429 `rate_limit_error` that a request with a JSON output schema can return before Claude runs. It signals that the organization has spent its share of compile time, for instance by sending many different schemas. Schemas compiled earlier can then fail the same way. Retry later or send fewer distinct schemas. Claude Models on Google Cloud (Google managed) and Amazon Bedrock return 529 instead.